How can Anthropic tell that a request from an iPhone or Mac comes from a real, untampered copy of a developer's app? The installation proves that it matches the app the developer registered in the Claude Console, and only then does the device receive a short-lived access token whose usage is charged to the workspace. The proof is made per installation, using Apple's App Attest service, and the Claude API authentication method built on it is called App Attest.